`userName` and `username` are two spellings of a join config field in Zoom Video SDK React Native apps, and which one applies depends on the version. The troubleshooting guide in the Zoom plugin for Claude, found in anthropics/knowledge-work-plugins, lists this mismatch among the things to check when a session join fails. Its advice is to validate the join config fields and their naming, which here comes down to the capitalization of a single letter.